The **Draining** status has no timer. In Enterprise Frontier Safeguards (EFS, beta), it marks a customer-owned Amazon S3 bucket that a workspace used before and none uses now, and it doesn't end by itself. Deleting the storage destination ends it, and so does selecting the bucket for a workspace again. If deleting the storage destination isn't possible, speak with your Anthropic account team before you remove Anthropic's access to the bucket.